Priya runs a small tutoring company and wants its booking site to work with Zoom. The documentation covers many products, and she has no wish to read all of it before learning which part applies to her.

The Zoom plugin addresses this problem. It is a Claude plugin for planning, building and debugging Zoom integrations, and it is kept as a partner-built plugin under `partner-built/zoom-plugin` in the anthropics/knowledge-work-plugins GitHub repository. It helps with four jobs: choosing the right Zoom surface (the Zoom product or interface to build on), shaping an implementation, debugging failures, and routing to the right Zoom references. Its README says it does this "without making the user read the whole doc tree first." Priya would install the directory as a local Claude plugin and could begin with `/start`, which takes a Zoom app idea and routes it to a product and build path.